**Design note: cost reporting for Claude in Microsoft Foundry**

This note lists the billing behavior that an internal spend report for Claude in Microsoft Foundry has to reflect.

*Unit.* Charges flow through the Azure Marketplace in Claude Consumption Units (CCUs), and the Azure bill presents them as one CCU line item. The CCU serves only for Marketplace Platform invoicing and takes the place of per-million-token invoicing. The report converts with a constant: one CCU is $0.01 USD, so 25,000 CCU corresponds to $250 of fees.

*Origin of the number.* Anthropic prices token usage in USD at the same standard per-model, per-feature rates listed for Claude models, subtracts any negotiated discount, turns the result into CCUs at $0.01 USD each, and reports that quantity to the Azure Marketplace. The CCU figure is therefore already net of discounts, and the report must not discount it again.

*Timing.* Metering to the marketplace is hourly, while invoices are monthly. The payment model is postpaid only. No prepaid credits exist, so the report needs no credit balance field.

*Tax.* Metered CCUs exclude tax, which the Azure Marketplace handles. Amounts derived from CCUs should be labeled pre-tax.

*Visibility.* Azure Cost Management shows aggregated CCU.

*Extension to AWS.* Claude Platform on AWS shares the unit, conversion, hourly metering, monthly invoicing and arrears-only payment, with AWS Marketplace handling tax. Its cost views are AWS Cost Explorer for aggregated CCU and the Claude Console, accessed through the AWS Console, for a real-time breakdown.